**What screens does a brand-new user click through after picking "Continue with Claude" on my connector?**

There are three pages, in this order:

1. **Claude's approval page.** It shows the name of your OAuth app, which you set up in the Claude Console, and the details that the app asks for.
2. **Your sign-up steps.** These include your privacy policy and terms.
3. **Your permission screen.** Here the person allows Claude to access their account with you.

After the third page, the person returns to Claude with your MCP connector connected. You can optionally place a page of your own ahead of Claude's approval page. Sign-in with Claude for connectors is a beta feature for remote connectors with a Verified listing in the Connectors Directory.